**Beginner here: can I tell whether Claude called a tool just by seeing `stop_reason` equal to `tool_use`?**

That misses cases. A turn can hold a tool call while stopping with `max_tokens`, `refusal` or `end_turn`, so look at the content blocks of the completed message. In a streaming beta tool runner in the TypeScript SDK (`client.beta.messages.toolRunner` with `stream: true`):

```typescript
const message = await messageStream.finalMessage();
const hasToolUse = message.content.some((b) => b.type === "tool_use");
```

Combine that flag with `message.stop_reason` to decide whether the runner may execute the turn's tools. With `hasToolUse` true, only `tool_use` and `pause_turn` are safe to continue on; `end_turn` calls for a `break`, and `max_tokens` means the input was cut off, so throw. With it false, `max_tokens` just returns the truncated text. Stop on `refusal` and `schema_enforcement_failed` regardless of the flag.